Application inference profiles are unavailable to any Amazon Bedrock request that names an end customer's Enterprise Frontier Safeguards (EFS) project. This affects platforms, the companies that serve Claude to their own end customers through Bedrock and isolate each EFS customer in a separate project. Since every EFS request has to name that project, a platform's EFS requests can't use an application inference profile.